**Questions from a developer evaluating Claude Managed Agents tools**

*I keep seeing the word "beta". What does a beta header do?*

On Claude Platform, a beta header opens access to experimental features and new model capabilities before they become part of the standard API. The agent toolset of Claude Managed Agents, meaning built-in tools such as `bash`, `read`, `edit` and `web_search` that Claude uses autonomously in a session, is a feature of this kind.

*Do I lose anything by choosing Claude Platform on AWS over the Claude API?*

Availability of the toolset is the same on both. Each one serves it through the Managed Agents API, with beta status, for all models.

*My agent has to run on Amazon Bedrock. How can it search the web?*

The built-in web search tool is not available for Managed Agents on Bedrock, and neither is web fetch. For search, the agent can use AWS's Web Search Tool, which it reaches through Amazon Bedrock AgentCore Gateway. That tool belongs to AWS and is separate from the `web_search` tool in the agent toolset.

*Is Managed Agents covered by zero data retention?*

The status is "not eligible". Zero data retention (ZDR) does not extend to Claude Managed Agents or its agent toolset, with one exception: self-hosted Managed Agents under Legacy ZDR. The exception has two parts, self-hosting and Legacy ZDR, and it describes deployments that meet both.

*Does picking a different model change the ZDR answer?*

The ZDR status is stated for Managed Agents as a feature, and its single exception concerns self-hosting under Legacy ZDR, with no model named in it.